# Zoom Team Chat Webhooks: The Basic Model

The Zoom plugin is a partner-built Claude plugin kept in the GitHub repository anthropics/knowledge-work-plugins. Among the files of its team-chat skill is a guide titled "Webhook Architecture", at `skills/team-chat/concepts/webhooks.md`, which explains how to understand and implement Zoom Team Chat webhooks for interactive chatbots.

A webhook, as that guide defines it, is an HTTP POST request. Zoom sends it to the chatbot's **Bot Endpoint URL**, the address where the developer's server receives these requests, when a specific event occurs. Slash commands, button clicks and form submissions are examples of such events. The exchange has four stages:

```
User action in Zoom → Zoom sends webhook → Your server processes → Send response
```

A weather bot illustrates the stages. A user types "/weather San Francisco" in Zoom Team Chat, and Zoom POSTs to the Bot Endpoint URL. The server finds `payload.cmd = "San Francisco"` in the request, which is the text that followed the slash command. It calls a weather API and then sends a chatbot message back containing the weather data.

Each kind of user action arrives under its own event name. The guide lists three events that come from user interaction:

- `bot_notification` fires when a user messages the bot or uses a slash command. The weather request belongs to this type.
- `interactive_message_actions` fires when a user clicks a button.
- `chat_message.submit` fires when a user submits a form.